# Timeline: three days of agent and enterprise releases on Claude Platform

**December 8, 2026.** Workload authorization grants launched in beta for Claude Managed Agents on the Claude API, as part of agent identity. They let an agent call an OAuth-protected MCP server as itself, with no secret for the developer to store. Access was by request at https://claude.com/form/workload-authorization-grants.

**December 9, 2026.**

- The grants came to self-hosted Claude Managed Agents in beta. There, the developer's server can get an OAuth access token for each agent in place of a supplied token.
- Self-hosted Managed Agents also gained pausing. One request interrupts an agent's running sessions and refuses new work until the agent is unpaused, although some work can continue during the pause.
- The Admin API added a beta way to read and replace the IP allowlist of a Claude Console or Claude Enterprise (claude.ai) organization.
- Security center came out of beta for Claude Enterprise organizations.
- Microsoft Purview sensitivity labels (MIP labels) appeared in the Compliance API, in beta for Claude Enterprise organizations. The Activity Feed began showing the labels of files that members upload to a chat or project. The file metadata and chat messages endpoints could return the labels of files in chats too.

**December 10, 2026.**

- Project tags, which classify a Claude Enterprise organization's usage and cost, got a beta Admin API. It lists tag keys, adds values to a tag key's list, and sets tags on claude.ai projects.
- The Usage and Cost Analytics API added breakdowns by claude.ai project and project tag, in beta for Claude Enterprise organizations with access to project tags.